The cold-start-interview skill in Anthropic's `product-legal` plugin (claude-for-legal repository) limits how much Claude asks in one turn. "Never ask more than 2-3 questions in one turn" means 2-3 answerable prompts, with subparts counted, so one question with 5 subparts is 5 questions. The skill's test is whether the user can answer without scrolling; questions that do not fit on one screen are too many. Where possible, it prefers structured tap-through questions.